**`font` versus `font-size` in `.claude-button`**

Two lines in the `.claude-button` rule mention `0.875rem`, and only one of them is meant for editing:

```css
font: 500 0.875rem/1.4286 ui-sans-serif, system-ui, -apple-system, "Segoe UI",
  Roboto, "Helvetica Neue", Arial, sans-serif;
font-size: 0.875rem;
```

`font-size` is the single control for resizing the Claude button in Claude Platform OAuth (beta, subject to change). The size inside the `font` line stays untouched. Scalable dimensions are written as `calc(Nem / 14)`, where N is the pixel size when the text is 14 pixels; `min-height: calc(40em / 14)` is one example.